**Q: Do the five `allowManaged*Only` locks stop host apps from picking which models, API providers, or plugin marketplaces Claude Code permits?**

They don't. Three keys in parent settings, which an app passes when it launches Claude Code, get through with every lock set. Claude Code honors each one when the winning managed source leaves that key unset:

- `availableModels`, the model list.
- `allowedProviders`, the API provider allowlist, on Claude Code v2.1.285 or later.
- `strictKnownMarketplaces`, the plugin marketplace allowlist, on Claude Code v2.1.282 or later.

If your fleet restricts models, providers, or marketplaces, define the matching key in the winning managed source so that your value applies instead of the parent's.